**Q: What confirmation does `/legal-clinic:build-guide` give at the end?**

After saving the practice-area guide, this skill from the legal-clinic plugin in Anthropic's claude-for-legal repository shows the supervisor a brief "Guide written" message. It counts the custom intake questions, red flags and refer-out criteria, states the default pedagogy posture (`assist`, `guide` or `teach`) with any overrides, summarizes what routes to the supervisor versus the student, and gives the number of skills from other plugins wired in. The summary lines follow this template:

```markdown
- Intake: [N] custom questions, [N] red flags, [N] refer-out criteria
- Pedagogy: [posture default], with overrides for [list if any]
- Review gates: [summary of what routes to supervisor vs. student]
- Cross-plugin: [N] skills wired in
```